**Some of this morning's usage shows up with no tag at all in our reports, though I tagged the Claude project last night. Did my call fail?**

Not necessarily, because reports lag behind project tag changes. A change can take some hours to reach them, and in the meantime usage that happened after the change may appear under the previous value or under no value. Reports usually correct this within 1 or 2 days.

To see which tags the project holds, call Get Project Tags in the Admin API's project tags beta:

```
GET https://api.anthropic.com/v1/organizations/apps/projects/{claude_project_id}/tags
```